"Why can Claude open my lesson plans but not the worksheets in my other directory?" asked Miguel, a high school chemistry teacher checking a Cowork task from his phone. Later that evening, even the lesson plans were out of reach.

Both symptoms follow from how Cowork handles local files. Folders stay on the computer. Claude gets to them through the Claude Desktop app, reaches only the ones that Miguel has connected, and can do so only while the app is open. The worksheets sat in an unconnected folder, and by evening he had quit the app. Connecting that folder and leaving Claude Desktop running fixes both problems.

The folder boundary has exceptions worth knowing. Computer use (where Claude clicks and types on the screen), desktop extensions, and local MCP servers are not limited to the connected folders.